Take a request to the Claude API that uses structured outputs and treats the text `END` as the signal to stop generating. Inside a string property such as `caption`, the schema permits that text, so the JSON can end early there. At a position where the schema has no room for it, `END` is regarded as non-matching output instead. This is how a stop sequence behaves alongside a JSON schema.